**My append for tool results lives inside the `range resp.Content` loop, so each result becomes its own message. Does placement matter?**

Move it outside. In a manual tool-use loop with the Claude Go SDK (`github.com/anthropics/anthropic-sdk-go/v2`), all results belonging to one assistant turn travel together in a single user message. Declare a `[]anthropic.ContentBlockParamUnion` before iterating, add one `tool_result` block per tool call, and append the message once the iteration ends. `anthropic.NewUserMessage` is variadic, so you spread the slice with `...`. Break first if the slice is empty.

```go
toolResults := []anthropic.ContentBlockParamUnion{}
for _, block := range resp.Content {
    if _, ok := block.AsAny().(anthropic.ToolUseBlock); ok {
        result := "done" // replace with your tool's output
        toolResults = append(toolResults,
            anthropic.NewToolResultBlock(block.ID, result, false))
    }
}
if len(toolResults) == 0 {
    break
}
messages = append(messages, anthropic.NewUserMessage(toolResults...))
```